**Autosheet looks like a marketing and sales tool to me. I work in HR, so it's probably not aimed at my team, is it?**

HR is one of the fields that Autosheet's Claude marketplace listing names. It says teams use the plugin "wherever work lives in a spreadsheet" and gives accounting, finance, HR, inventory and education as examples, ending the list with "and more". Some of the bulk-processing uses do lean toward sales and marketing, such as scoring leads or generating SEO content. The plugin itself, though, is a general agent for Google Sheets work, with tasks such as fixing formulas, building reports and cleaning up data.